**Seeing how much has been spent beyond a Claude plan's limits**

A Pro, Max, or Ultra subscriber who wants to know what their extra Claude usage has cost so far this month, what they are consuming right now, or how their past consumption looked can find all three in one place. That place is the usage dashboard under Settings > Usage in the Claude account. Included plan usage and usage credits (purchased credits billed at standard API rates after a plan limit is reached) are shown apart from each other there.